Someone who needs a logo, icon, badge or label delivered as a PNG, PDF or EPS file can get one through a plugin for Claude. A badge wanted as a PDF fits its stated purpose, and so does a logo wanted as an EPS file. The plugin that covers these cases is called SVG Logo & Icon Maker, and it appears among the plugins in the Claude marketplace on claude.com.